Output such as `request-1: ...`, a custom ID followed by Claude's text, takes three nested lambdas in Java when the reply comes from the Message Batches API. The outer one runs only if the request succeeded. The middle one visits each content block. The inner one runs for blocks that hold text and prints the string from `text.text()`.

```java
response.result().succeeded().ifPresent(ok ->
    ok.message().content().forEach(block ->
        block.text().ifPresent(text -> System.out.println(id + ": " + text.text()))));
```

Here `id` is `response.customId()`, and the Anthropic Java SDK chain begins at `response.result().succeeded()`.